For a plant whose manufacturing execution system was built in-house, the person to ask is the developer who works on it, since nobody else can reliably say how it works. Access in that case usually comes through a database or an export, which puts such systems at Tier 4 or 7 on the access ladder. Commercial options include Aegis, Critical Manufacturing, Plex MES and Tulip; the cloud ones expose APIs, and Tulip is rated Tier 3. These ratings appear in the known-systems reference of the Claude for Manufacturing plugin's `custom-connector` skill.